**Both `ANTHROPIC_API_KEY` and `ANTHROPIC_AUTH_TOKEN` are set on our self-hosted Claude Managed Agents server. Which one does the gateway receive?**

The gateway receives the API key. Under the default `anthropic` provider, the server takes the gateway's address from `ANTHROPIC_BASE_URL` and the credential from either `ANTHROPIC_API_KEY` or `ANTHROPIC_AUTH_TOKEN`. If the key is still present when you add the token, the server sends the key to the gateway instead of the token.

So when the token is the credential your gateway expects, remove `ANTHROPIC_API_KEY` in the same change that adds `ANTHROPIC_AUTH_TOKEN`. On Docker Compose, the key is in `.env`. On Kubernetes, it's in the `cma-server-upstream` Secret, which has a different name if your server values file sets `earlierNames: true`.